Taplio's plugin for Claude runs on the user's own Taplio account, which is connected to their LinkedIn, according to Taplio. The company states that the plugin is not a scraper driving a hidden browser. It also says that the user has nothing to install and nothing to host, and that no cookie or password is shared.